**Questions and answers about the Code with Claude session on prompting agentic systems**

*Which Code with Claude session covers prompting for agentic systems?*
The session titled "The Prompting Playbook" does. It belongs to Anthropic's Code with Claude event and has its own page on claude.com.

*What does "The Prompting Playbook" cover?*
According to Anthropic's description, it covers how core prompting principles can be applied to agentic systems. Prompting here means writing the instructions and context that are given to a language model.

*What kind of system is meant by "agentic"?*
The description names three activities. The systems in question "plan, act, and adapt," and those are the systems to which the session applies its prompting principles.

*Which principles does it draw on?*
The description calls them "core prompting principles." The stated subject is how to use them with systems that plan, act, and adapt.

*Can the session be watched after the event?*
Yes, a recording exists. The session page offers it under the label "Watch recording."

*Where is the session page?*
It is at https://claude.com/code-with-claude/session/ldn-the-prompting-playbook, among the Code with Claude session pages on claude.com.